On Claude Models on Google Cloud (Anthropic managed), setting up a customer-managed key (CMEK) begins in the Google Cloud console, from which you open the Claude Console. Next, you follow the steps for your own key in Add cloud resources. A bucket is not required in order to use the key, and the role you need is `roles/claude.admin`. Claude Platform on AWS doesn't follow this path and has a CMEK setup procedure of its own.